Resumable Messages are eligible for zero data retention (ZDR). This Messages API beta on Claude Platform lets one assistant turn pause and continue in a later request with a resumption token. Eligibility of the feature does not override the rules of the model that serves the request: a model's own data retention requirements still apply when Resumable Messages are in use.